Every few weeks a growth manager sees her ads lose their pull, and the numbers explaining why sit in dashboards her designers never open. Runway built Runway Ads for this situation. Ads had become one of the biggest uses of Runway Agent, its Claude-based creative agent, faster than Runway expected. They wear out quickly, and brands need more new ones to test than most teams can produce. Performance data also lived in ad tools while the creative was made elsewhere, so useful insights rarely reached the people making the next ad. Runway Ads is the same agent connected to a brand's Meta, Google, TikTok and LinkedIn accounts. It entered beta in September and became generally available in October.